A producer connecting a film call-sheet generator picks one entry from her list of Claude organizations and is refused. The developer starts rechecking his app's settings, then notices that the message differs from the usual refusal text.

The app uses linked billing in Claude Platform OAuth (beta), and its redirect URI received `error=access_denied`. Usually the `error_description` is `the user declined the request`, a phrase shared by four causes. This one reads `the request cannot be approved for this organization`, which is specific: the organization that the producer selected can't approve the app.

No connection was made. The developer asks her to select another organization and sends her to approve with a new pushed authorization request. Showing "Try a different organization" for this exact description would guide the next customer directly.